**A teammate showed me the response from our OpenShift pod's token exchange with Anthropic. It has a string beginning `sk-ant-oat01-` and a number called `expires_in`. Is that good, and is the number a timestamp?**

That response means the exchange succeeded. With Workload Identity Federation (WIF), a pod presents its projected Kubernetes service account token and gets a Claude API credential back. On success, the response carries an `access_token` whose value starts with `sk-ant-oat01-`, together with `expires_in`.

The `expires_in` field is a value in seconds, not a timestamp. Those two fields are what to look for when verifying a new setup. A failed exchange looks different: it can come back as a `401` `authentication_error` with the message `Authentication failed`.